Over two months, Gareth's event-planning agent on the Claude API has gathered notes on venues, caterers and transport. His workaround is to concatenate all of it into the first prompt of every run, even when the day's question concerns only caterers.

The Claude API's memory tool (`memory_20250818`) offers just-in-time retrieval instead. Notes live in a persistent `/memories` directory, and the agent pulls the relevant pieces on demand rather than having all prior knowledge loaded into the first prompt.

The Claude Cookbook context engineering tutorial (March 20, 2026) showed the pattern. Its follow-up session began with 1,952 tokens of context, ran `view` on `/memories` to list the directory, and then ran `view` on the notes file it found there. Gareth can have his agent save findings to `/memories` and drop the pasted block, accepting a tool call for each read and write.